Asked how to tie a bowline, a sailing app's assistant fetches the tide tables first. It does the same for questions about sail trim and rope care. The assistant runs on Claude Opus 4.5, and its system prompt still holds a line written for an older model that kept forgetting the tool:

```text
CRITICAL: You MUST use this tool when...
```

This is overtriggering: calling a tool or skill more often than the task warrants. Claude Opus 4.5 and Claude Opus 4.6 are more responsive to the system prompt than previous models, so language designed to cure undertriggering might now push them too far.

The remedy is to soften the aggressive wording into normal prompting:

```text
Use this tool when...
```

The developer completes that sentence with the real condition, a question about tides or departure times, and drops the capitals.